**I was under the impression that Claude Managed Agents sessions are frozen once created. So renaming one or changing its tools means starting over?**

No, several things remain editable. An update to an existing session can override its `title` and its `metadata`, plus `agent.tools` and `agent.mcp_servers`. Those last two are session-local, so the override applies to that session.

Two fields are more restricted. `budget` is the session's spend cap, present when one was set at creation, and an update can only change or remove it. Its amount is in cents, so "500" is $5. `vault_ids`, which references MCP credentials, is create-only, and an update request that sets it is rejected.